# How to update and repackage an existing skill with skill-creator

Users sometimes want an installed skill changed instead of a new one written. The skill-creator skill, from the anthropics/claude-plugins-official repository, gives Claude the following procedure for that case, and it applies on Claude.ai and in Cowork.

1. **Record the name and keep it.** Claude notes the skill's directory name and the `name` field in its SKILL.md frontmatter and uses both unchanged. An installed `research-helper` comes back as `research-helper.skill`, not `research-helper-v2`.

2. **Work on a copy.** The installed path may be read-only, so Claude copies the skill to `/tmp/skill-name/`, makes its edits there and packages from that copy.

3. **Package the folder.** The packaging command turns a skill folder into an installable `.skill` file:

```bash
python -m scripts.package_skill <path/to/skill-folder>
```

The script behind it, `package_skill.py`, works anywhere that has Python and a filesystem. That covers Cowork, and it covers Claude.ai, where the user can download the result.

4. **Stage manual packages.** When Claude packages by hand, it builds in `/tmp/` first and then copies to the output directory, because a direct write may fail on permissions.

5. **Point the user to the file.** Once packaging is done, Claude gives the user the path of the `.skill` file so that they can install it.

One condition governs the skill's step titled "Package and Present". Claude first checks whether it has the `present_files` tool, and it skips that step if the tool is absent.